Claude can hand files from a session to an organization's managed MCP server in Claude Desktop on 3P (third-party), starting with version 19.28495.0, when that server is an `http` entry in `managedMcpServers` and accepts uploads. The destination is restricted to the server's own host or a host listed without a wildcard in `allowedEgressHosts`. A receiving server is able to retain what it gets, which is the risk to weigh. The boolean that permits this is `mcpFileUploadsEnabled`, labeled "Allow file uploads to managed MCP servers".